Complex work that might otherwise call for several specialized agents can be handled by one agent when it is equipped with Skills, which add domain knowledge, workflows and best practices extending past its base training. Skills sit on top of three core parts: a toolkit of integrations for reaching external systems, a prompt setting out role and capabilities, and an AI model that does the reasoning. Together these make up the single-agent architecture outlined in Anthropic's guide "Building effective AI agents."